`render_short.py` is the script that the `morning-plant-pulse` skill (Claude for Manufacturing plugin) uses to produce its short Operations page. Claude runs it after publishing the dashboard, so that the short page can link to it:

```
python3 -I <this skill's folder>/scripts/render_short.py --out pulse-output [--full-page-url <url>]
```

The script writes `operations-short-<site>-<day>.html` beside the figures and checks itself. If the check fails, it writes nothing, and the reply says so. The short page is separate from the Operations Command Center dashboard and never replaces it.